Jonas, a backend contractor, has his editor open in front of him, yet Claude Code behaves as if no editor were running. Restarting both programs hasn't helped the automatic connection find it.

During connection, Claude Code validates IDE lockfile entries. The environment variable `CLAUDE_CODE_IDE_SKIP_VALID_CHECK` skips that validation when it is set to `1`, and it is meant for Jonas's symptom: auto-connect fails to find the IDE despite the IDE running. He works in Windows CMD, so he sets it before launching:

```batch
set CLAUDE_CODE_IDE_SKIP_VALID_CHECK=1
claude
```

This lasts for the current terminal session. If it solves the problem, running `setx CLAUDE_CODE_IDE_SKIP_VALID_CHECK "1"` and opening a new terminal sets it for every session.